# Self-check: the order of events in a basic Claude text stream

**Exercise 1.** Put these Messages API streaming events in order for a one-block text reply: `message_delta`, `content_block_stop`, `message_start`, `message_stop`, `content_block_delta`, `content_block_start`.

*Answer.* The order is `message_start`, `content_block_start`, `content_block_delta` (potentially many), `content_block_stop`, `message_delta` (one or more), `message_stop`. A longer reply can repeat the three block events for several content blocks, and `ping` events may fall in between.

**Exercise 2.** A logger reads `stop_reason` from `message_start` and always records `null`. What is wrong?

*Answer.* That event carries the message before anything is written: `content` is `[]`, `stop_reason` is `null`, and `usage` has starting values such as `{"input_tokens": 25, "output_tokens": 1}`. The stop reason, for example `"end_turn"`, is sent in `message_delta` along with `usage.output_tokens`.

**Exercise 3.** What text does `content_block_start` hold for a text block?

*Answer.* It holds none. The block opens as `{"type": "text", "text": ""}`.

**Exercise 4.** Who has to handle these events by hand?

*Answer.* A developer building a direct API integration does. Anthropic's advice for streaming mode is to use the client SDKs.

**Exercise 5.** Using the Anthropic Python SDK, print a reply from `claude-opus-5-6` as it arrives.

*Answer.*

```python
client = anthropic.Anthropic()

with client.messages.stream(
    model="claude-opus-5-6",
    messages=[{"role": "user", "content": "Hello"}],
    max_tokens=256,
) as stream:
    for text in stream.text_stream:
        print(text, end="", flush=True)
```